Setting `inferenceFoundryAuthFlow` to `browser` selects the browser flow for Entra ID sign-in in Claude Desktop on 3P with Microsoft Foundry. The app opens the Microsoft sign-in page in the default browser, where the user signs in and approves access. The browser then shows a confirmation page, and the user switches back to the app. Unlike the default device-code flow, this one has no code to enter.